The error bars on a dishwasher-troubleshooting bot's best version are too wide to say whether it beats the original. The developer of this Claude-powered bot plans to copy the version into a fresh folder and call it a new round, just to collect more samples.

With `/claude-api hillclimb`, no new round directory is needed. The report recomputes from whatever rows exist in a variant's `results.jsonl`, so she tightens the interval by running more reps (repeat runs of the same cases), appending them to that file and rebuilding. She appends extra reps to the baseline's file too, so the comparison stays fair.

The rebuild uses `build-report.mjs`, or `build-report-lite.mjs` when the full builder is not on disk, run with `node` or `bun` on `.claude/hillclimb/<flow>/`. It should start after the runner has exited, because a build during appending shows scores from a partial run.